**Decision guide: should this customer use linked billing?**

Linked billing (beta) lets a platform's customer link its own Claude Console organization through OAuth, so that Anthropic bills the customer directly and the platform holds no API key. It works only for Console organizations that Anthropic bills directly. For a customer that meets that condition, two more questions settle whether linking fits.

**Does the customer need HIPAA, FERPA, or CMEK coverage?**

If it does, don't link it. Customers with these requirements can't link during the beta. The reason lies in where the work happens: linked requests run in the platform's organization, and only the billing goes to the customer. The customer's business associate agreement (BAA) therefore doesn't apply to those requests. The same is true of its encryption keys and its retention settings, zero data retention included. Content is handled under the platform organization's agreement with Anthropic.

**Does the customer have a way to pay that linked usage accepts?**

Charges land on the customer's prepaid balance or its invoice.

| What the customer has | Can it pay for linked usage? |
|---|---|
| Purchased credit (prepaid balance) | Yes |
| An invoice, when billed monthly | Yes |
| A billing correction from Anthropic | Yes |
| Credits written into its agreement | Yes |
| Promotional credits | Some can't be used |

A customer that holds only promotional credit shouldn't assume the credit will cover linked usage. Anthropic may update which credits are eligible as its credit programs change.

A platform can keep offering customer API keys alongside linked billing and move customers over at its own pace, so linking doesn't have to happen for every customer at once.